**Real-world Mac tasks for LLM agents**

Launching an app, managing windows, interacting with user-interface elements, automating a browser, capturing the state of the desktop and executing shell commands are all tasks that an LLM agent can perform on macOS with the right server behind it. MacOS-MCP, listed in the Claude marketplace, is an MCP server that makes such tasks available, and it relies on macOS's own native accessibility and automation APIs to do so.